Back from two weeks of leave, a hospital procurement officer needs to work out what her team decided about a new glove supplier. The discussion happened in Slack, spread over a channel, a long chain of replies and an attached spreadsheet, and she can't recall who led it. Claude can't help her write a summary without seeing any of that.

The Slack connector for Claude, found in the Claude marketplace, supplies the missing material. It can search and retrieve five kinds of Slack content: messages, channels, threads, files, and users. Each part of her question falls under one of these, since the replies are a thread, the spreadsheet is a file, and the colleague is a user. The connector's listing says that this search and retrieval gives Claude "the context to streamline your work". She adds the connector through the Add to Claude link on its listing.